An upstream `400 invalid param` error from a Zoom MCP tool means that the tool reached the downstream Zoom API, but one of the arguments passed to it was invalid. The troubleshooting guide in the partner-built Zoom plugin for Claude cites one observed case, a call to `create_file_with_content` with a bogus `parent_id`. The fix is to remove the bad argument or replace it with a valid value, and then retry the tool call.